The `/ip-legal:takedown` skill in the ip-legal plugin of Anthropic's claude-for-legal repository adds a step for users who are not lawyers. Before the gate clears, meaning the check that runs ahead of final output, such a user gets a one-page brief for a conversation with an attorney. The skill calls the brief particularly important for DMCA counter-notices, which it describes as the step before litigation.